On the Linked billing button, one of the two Claude buttons in Claude Platform OAuth, the text to use is "Link your Claude organization". The button displays both the Claude name and the Claude logo, and the Linked Billing Beta Terms explain how a developer may use them. Those terms are at https://www.anthropic.com/legal/linked-billing-terms. Claude Platform OAuth is a beta service that can change and might not be suitable for production use.